An unsandboxed retry in Claude Code is Claude's request to rerun a command outside the Bash sandbox, such as after the command fails. Claude can make this request by default. In the Manual permission mode you see a prompt, and in a terminal its title includes the word **unsandboxed**. Three things can approve the request with no prompt: a matching allow rule, the classifier that reviews Claude's actions in auto mode, or `bypassPermissions` mode.